**One afternoon to reduce what our Claude API agent costs. What gets my time first?**

Prompt caching. It comes before every other cost lever, ahead of input cleanup, batch processing, effort changes and model choice. An agent resends its entire conversation on each turn, and caching bills the already-cached part at the model's cache-read rate, a small fraction of base input, without lowering output quality. In Anthropic's published runs it was the largest single lever on every model and benchmark measured, cutting agent-loop cost several-fold at high hit rates. Those results are directional, so measure your own workload.

Once caching is in, leave it on permanently. It isn't a stopgap to strip out when the bill looks acceptable or when you move on to other levers.